Omar is writing a multi-condition rule for the hookify plugin and gets stuck on the first line of each condition. He wants to look at a file's location in one rule and at a shell command in another, and he needs the exact words for each.

Every entry in a rule's `conditions` list has a `field` naming what to check. The writing-hookify-rules skill, from Anthropic's claude-plugins-official repository, ties the choices to the event. For `bash` events the field is `command`. For `file` events it can be `file_path`, `new_text`, `old_text` or `content`. Rules on `prompt` events can check `user_prompt`.

For Omar's file location rule, a condition looks like this:

```yaml
conditions:
  - field: file_path
    operator: regex_match
    pattern: \.env$
```

His shell rule would use `field: command` with `event: bash`.